`--nested-model-call-budget <n>` sets the maximum number of model calls per session through `--nested-model-access`, the Claude Code self-hosted runner option (v2.1.327 or later) that lets session commands run `claude -p`. The default is `200`, and the environment variable is `SELF_HOSTED_RUNNER_NESTED_MODEL_CALL_BUDGET`. The limit counts calls and doesn't cap spend. The count restarts with the runner, and when the session moves to another runner. Self-hosted environments are in public beta on Team and Enterprise plans.

```bash
--nested-model-access --nested-model-allow <model-id> \
--nested-model-call-budget 50
```